A city council candidate has a public forum in ten days. She has been rehearsing in front of a mirror, but the mirror never argues back, and she worries that she has only heard the weak versions of her critics' case on zoning.

Claude fits this need because it can both research and build. Given her position, Claude researches the strongest viewpoints against it in depth. It then turns that research into a debate practice simulator, delivered as an artifact, which is an interactive tool that Claude creates for her to use. Inside the simulator she defends her arguments against an opponent and gets immediate feedback on her responses. To begin, she tells Claude her topic and the objections she has already met, asks for an interactive simulator, and says she wants feedback after each round.